# Worked example: an hour of Claude Tag access tokens

An organization has connected its authorization server to Claude Tag, leaving the optional **Resource** and **Scope** fields blank. The server issues access tokens with `expires_in` set to 3600 seconds. Two Slack channels, #orders and #support, use the connection.

**9:00.** Claude needs the API in #orders and sends an RFC 7523 JWT bearer grant, an HTTPS `POST` with `Content-Type: application/x-www-form-urlencoded` and `Accept: application/json`. Because nothing was set for `resource` or `scope`, the body has two fields:

```text
grant_type=urn:ietf:params:oauth:grant-type:jwt-bearer&assertion=<identity token>
```

One hour falls within the cacheable range of 5 minutes to 1 day, inclusive, so the access token is cached for reuse until about 9:55.

**9:10.** A request starts in #support. The cache is per channel, so the #orders token isn't used and the server receives a separate grant. Seeing a further grant for either channel during the hour would also be normal.

**9:20.** The API answers a #orders call with a plain `403`. The cached token stays in place.

**9:30.** The API answers #orders with `401`. Claude drops the cached token and exchanges a new one on the next request. A `403` with a `WWW-Authenticate: Bearer` challenge whose error is `invalid_token` would have the same effect. In both cases, a token that was just issued is not dropped.

Other lifetimes give different results:

| `expires_in` | Result |
| :- | :- |
| 240 | Not cached; a new exchange on every API request |
| 480 | Reused for 4 minutes, half of a lifetime under 10 minutes |
| 86400 | Reused until about 5 minutes before expiry |
| 172800, or omitted | Not cached; a new exchange on every API request |